An organization owner let staff move their Claude Desktop data to new computers, and a data scientist reports that his chats arrived while his saved skills and local MCP servers didn't.

In Claude for Government, the **Export and import between computers** switch, under **Settings > Config > Product availability** in the admin portal, allows the zip file move. Four kinds of data each need their own switch on as well:

| Data | Switch |
| - | - |
| Skills | **Let members create skills** |
| Scheduled tasks | **Scheduled tasks** |
| Plugins | **Let members add their own plugins** |
| Local MCP servers | **Let members add their own connectors** |

For the data scientist, the owner checks **Let members create skills** and **Let members add their own connectors**. Imported skills, plugins, and scheduled tasks arrive turned off.